Three to five sentences carry the main story of a deal flow digest slide, each distilling one of the period's most important signals and backed by data. An example runs: "AI sector raised $2.4B across 8 rounds — 3x the prior week, led by a $800M mega-round from [Company] at a $12B post-money valuation." The funding-digest skill in S&P Global's plugin (anthropics/financial-services) calls these one-sentence, punchy statements key takeaways and tells Claude to make them the slide's centerpiece.